Command output alone should settle the matter, reasons a developer at a cheese cooperative who never looked at last year's notes. On a Claude Enterprise MCP tunnel, though, a proxy can use an old certificate authority (CA) that the fingerprint command doesn't print.

Add the old fingerprint from your records to the in-use list when either applies:

- A CA replacement failed or is unfinished, or a CA was lost, and some proxy (an added host's included) might still serve the old server certificate.
- An install that has ever connected prints nothing, or prints a fingerprint that an Owner can't find under **Certificates**.

With no record for such a case, revoke nothing and contact your Anthropic account team. Revoking a CA still in use fails that install's requests immediately. Research preview tunnels need release 3.0.0 or later.